**Will the code from `modernize-transform` just be our COBOL transliterated line by line?**

It isn't meant to be. Step 2 of the Code Modernization plugin's `modernize-transform` command tells Claude to write what a senior engineer in the target stack would write from the specification, not from the legacy structure. That rules out mirroring COBOL paragraphs as methods or keeping names like `WS-TEMP-AMT-X`, and calls for the target's idioms: records, streams, injection and proper error types. The implementation goes in `modernized/$system/$module/src/main/` and includes the domain model, service logic, API surface and configuration. Each class carries a short comment linking it to the business rule IDs that it implements.